**I assumed Claude's SDK thread helper was a bare wrapper for plain chat, so I was about to hand-write `thread` requests to get streaming and structured output. Necessary?**

It isn't. The helper for message threads (beta, on the Messages API) can stream a turn, produce structured output and run a tool runner on the thread. Alongside its send method it also offers `append`, `update`, `fork` and `params`. The last three are how you change `system` or `tools` once a thread has a response: `fork` then `update` before the fork's first turn, or a new thread built from `params`. Staying with the helper keeps its automatic beta header and its replay handling. When streaming, read each stream to the end or close it. Python needs `anthropic` 2.2.0 or later, TypeScript `@anthropic-ai/sdk` 1.2.0 or later.